**Can a browser agent also answer in Discord?**

Someone who has a research agent running in a web page might next be asked to offer it in Discord, or in Slack, Teams, or WhatsApp. Among the sample apps for Claude Managed Agents (beta), one reaches those four destinations with the handler it already has. The piece that gets replaced is the Vercel Chat SDK adapter, and the sample is the Chat SDK quickstart in the `anthropics/claude-quickstarts` GitHub repository, under `managed-agents/chat-sdk`.